The Section 10.4 guidance of Anthropic's clinical-trial-protocol skill covers storage, re-contact and withdrawal for trial specimens. The protocol specifies a storage duration, for example "Specimens stored for up to 15 years" or "indefinitely", and a location, either a biorepository or a sponsor facility. Contact information is kept separately from specimens, and participants may be re-contacted for additional studies only if they consented. A participant may withdraw consent for future use and request destruction of specimens at any time, though data already generated from them may be retained.